**How do I make Claude stop right now if it starts clicking the wrong thing on my Mac?**

Press `Esc` in the terminal where Claude Code is running. You can stop computer use, the Claude Code CLI feature that lets Claude click and type in macOS apps, at any time this way.

There is a second place to press it. When Claude has full control of your screen, `Esc` also works inside an app you approved for the session. That option is tied to full control, so use the terminal when Claude is working in the background.

If Claude carries on after `Esc`, press `Ctrl+C` in the terminal.